Wall-clock time is a poor timing measure for a model sweep, since retry backoff, user-simulator turns and tool execution all add to it, making it depend on the run's parallelism. A better figure is `agent_generation_seconds`, which totals only the time the agent's model spends generating on each turn. It is recorded for every example in every configuration, alongside the judge's `passed` boolean and the `input_tokens` and `output_tokens` counts, added up over all turns in agentic evals. Together these make up the minimum instrumentation in the eval-audit-and-sweep skill's sweep guide.